The cowork-plugin-customizer skill in Anthropic's knowledge-work-plugins repository gives different instructions for its scoped and general modes. In scoped customization, where the user named a specific part of the plugin, Claude is told to find the relevant sections and focus only on those, without scanning the entire plugin or presenting unrelated customization items. In general customization, where the user wants broad changes, Claude is told to read the plugin's files to understand the current configuration and then ask the user what they would like to change.